**Calling Amazon Bedrock from Claude apps gateway with an IAM role**

Claude apps gateway can authenticate to Amazon Bedrock through the AWS default credential chain, picking up the ECS task role, or IRSA when it runs on EKS. An empty object, `auth: {}`, requests that behavior. The IAM policy in Anthropic's example AWS deployment (a sample rather than a supported production setup) is written with `$AWS_REGION`, so the upstream's `region` should match for the policy's ARNs to cover it. Both keys belong to a `provider: bedrock` entry in the `upstreams` list of `gateway.yaml`.

```yaml
upstreams:
  - provider: bedrock
    region: <your-region>
    auth: {}
```